Search results in Claude Managed Agents can be localized using information about where the user is. The location provided for this purpose is approximate. Within the beta Agents API, which covers creating, listing, getting, updating and archiving agents, the object that represents this approximate location for search result localization is called `BetaManagedAgentsUserLocation`.